**The history Claude sees is no longer the history I sent. Whose edit is that?**

I switched on context editing and thinking clearing for a long coding session on the Claude API. Should my audit for broken thinking blocks list those as causes?

**Answer:** Leave them off the list. With preserved thinking, the API runs a prefix check on each replayed thinking block to confirm that the conversation before it is unchanged, and that check looks at the request exactly as your client sent it. Whatever the API adds or rewrites on its own side is never counted as an edit. That covers context editing, thinking clearing, server-side compaction and text the API injects itself. Point your audit at changes your own code makes to the request before sending it.